**Our runbook says to create a fresh user profile any time a customer reconnects billing. Is that required?**

No, so the runbook can drop that step. With Linked billing, the Claude Platform OAuth beta feature that bills your app's requests to a customer's Claude organization, you can link a customer again with the same profile after their connection has ended. Until then, their profile reads **Unlinked** on your User profiles page, which is where you can see that the link is gone. While no new connection exists, requests billed to that customer are refused with `user_profile_billing_not_authorized`.